`worker.run()` starts continuous polling of the work queue on a Python `EnvironmentWorker`, the always-on self-hosted worker for Claude Managed Agents (beta). The worker is constructed inside an `AsyncAnthropic` context from the client, an environment ID, an environment key and a working directory that already exists.

```python
import os
from anthropic import AsyncAnthropic
from anthropic.lib.environments import EnvironmentWorker


async def main() -> None:
    environment_key = os.environ["ANTHROPIC_ENVIRONMENT_KEY"]
    environment_id = os.environ["ANTHROPIC_ENVIRONMENT_ID"]
    async with AsyncAnthropic(auth_token=environment_key) as client:
        worker = EnvironmentWorker(
            client,
            environment_id=environment_id,
            environment_key=environment_key,
            workdir="/workspace",
        )
        await worker.run()
```

For a clean exit, run it as a task and cancel that task.